**Is AI disruption in teaching supposed to be a good thing or a bad thing? I've taught for twenty years and I'd like to know where Claude Academy's teaching AI Fluency course comes down.**

It can be either, depending on the disruption. In the lesson "AI's impact and your discipline", some disruptions are described as opportunities to leverage and others as problems to solve. The lesson supplies frameworks for analyzing AI's impacts, but it leaves the sorting to you: the educator's expertise is what determines whether a given change belongs among the opportunities or the problems. With twenty years in the classroom, you'd use those frameworks alongside your own knowledge of the field to make each call.